`createUser(userInfo, accessToken)` is an example function in the Zoom plugin's "User and Meeting Creation Chain" guide (anthropics/knowledge-work-plugins). Using axios, it creates a Zoom user with the action `'create'`, defaults the user type to 1 (Basic) and treats the password as optional. It reads HTTP 409 as the user already existing and HTTP 400 as invalid user data.

```javascript
if (error.response?.status === 409) {
  throw new Error(`User ${userInfo.email} already exists`);
}
if (error.response?.status === 400) {
  throw new Error(`Invalid user data: ${error.response.data.message}`);
}
```